**When the Zoom Video SDK for Windows does something unexpected**

Unexpected SDK behavior calls for a look at working code before troubleshooting begins. A developer can see there how the Windows message pump is implemented, how audio gets connected, how errors are handled and how memory is managed. That order of work comes from the Zoom plugin's video-sdk/windows skill, and the working code it points to is the set of official Zoom samples for the Zoom Video SDK for Windows.